The "bound to a different conversation" 400 error on Claude Sonnet 5.6 comes from a Messages API check that the system prompt, tools, and messages before a returned thinking block haven't changed. Direct edits aren't the only trigger. Leaving an empty thinking block out of the history can fail the check, and a change in an MCP server's tool list can too. Any migration fix that alters a request's tools belongs in new conversations only.